**Old CA fingerprints from your records**

An old certificate authority (CA) fingerprint from your records joins the in-use list of a Claude Enterprise MCP tunnel because a proxy can use a CA that the fingerprint command doesn't print. Add it in either case:

- A replacement failed or is unfinished, or a CA was lost, and a proxy (an added host's included) might still serve the old server certificate.
- An install that ever connected prints nothing, or a fingerprint absent from **Certificates**.

Without a record, revoke nothing and contact your Anthropic account team. Research preview tunnels need release 3.0.0 or later.